**`name`, `description`, `input_schema`: MCP tools in Anthropic format (Ruby)**

`name`, `description` and `input_schema` are the three fields that the Ruby Model Context Protocol (MCP) tutorial client copies from each MCP tool to build Anthropic tool definitions. The resulting list is sent to Claude. When a response arrives, the client sorts its blocks by matching on two Anthropic Ruby SDK classes, `Anthropic::Models::TextBlock` and `Anthropic::Models::ToolUseBlock`.

```ruby
available_tools = @mcp_client.tools.map do |tool|
  { name: tool.name, description: tool.description, input_schema: tool.input_schema }
end
```